**Five science gifts from one unmodified question**

The Scientific Explorer My First Science Kids Science Experiment Kit ranked first, scoring about 0.773, and the Super Science Magnet Kit followed it. Three more products completed the list in descending score order, the last at about 0.765, and science kits made up most of the five. These results came from embedding the question "I want to get my daughter more interested in science. What kind of gifts should I get her?" exactly as written and searching a Pinecone index with it. The example is the first query in the Claude Cookbook recipe "Retrieval-augmented generation using Pinecone", dated February 18, 2024.